Two speed-up ideas sit on the whiteboard of a team building a patent-search agent on the Claude API. One is to send the same request twice and keep whichever answer arrives first. The other is to split a search across several helper agents running at once.

These are hedged requests and concurrent subagents, and both are paid latency levers: each adds to what a task costs. Before measuring either, the team needs today's cost per search, what the lever would add according to current documentation, and a decision on whether cost per task may rise. A "no extra cost" limit applies to the total per task, so a paid lever can still be tried when paired with savings such as a smaller model or fewer output tokens. The pairing counts only if its measured total stays within the limit and quality holds.